# Troubleshooting `ant` CLI authentication for the WIF Admin API

These entries cover the Claude Admin API endpoints for Workload Identity Federation (WIF), which need an OAuth bearer token with the `org:admin` scope. The interactive entries assume the latest `ant` CLI and this sequence, run in the shell that makes the requests:

```bash
ant profile list   # the asterisk shows the active profile
unset ANTHROPIC_API_KEY
ant auth login --profile admin --admin
export ANTHROPIC_AUTH_TOKEN=$(ant auth print-credentials \
  --profile admin --access-token)
```

**The exported token seems to be ignored.** Check `ANTHROPIC_API_KEY`. When it has a value, both the SDK and the CLI authenticate with the key. Unset it.

**Login stops with `This organization doesn't allow signing in without an API key`.** The `--admin` flag requests `org:admin` in addition to the usual sign-in scopes. Rerun the commands with `--scope "org:admin"` in its place. You get a token for managing the organization, without the ability to call Claude.

**Requests worked earlier and now return 401.** Interactive tokens have a short life. Refresh by rerunning the `export`. If that does not help, run your original `ant auth login` command again, followed by the `export`.

**In CI, the first `ant` command succeeds and the next is rejected.** Federation flags and environment variables cause a fresh exchange of the identity token per command. By default, an identity token carrying a `jti` claim, as GitHub Actions tokens do, is accepted only once. Switch to a federation profile so that the access token is cached between commands.

**In CI, the workspace setting has no effect on the exchange.** `ANTHROPIC_WORKSPACE_ID` is required only for a rule enabled for all workspaces or for more than one. The CLI differs from the SDK by passing it only through a federation profile, and `--workspace-id` never reaches the exchange. Define `workspace_id` in a federation profile and select it with `ANTHROPIC_PROFILE`.